At the end of the day, a site reliability engineer closes Claude Code, assuming that this also ends the log export he started by mistake. The next morning, the remote service shows that the export ran all night.

The export was an MCP task, a long job that a Model Context Protocol (MCP) server carries out itself (Claude Code v2.1.304 or later). When someone exits Claude Code without backgrounding the session, a task on a remote server keeps running.

He has two options next time. If the job is unwanted, he stops it before quitting: run `/tasks`, select it and press `x`. That asks the server to cancel, although the server may still finish the work. If he wants the output, he can exit and resume the same session later.